**Q: Is it true that an `@internal` tag in a file-header comment can strip an import out of the published types of `@anthropic-ai/sdk`?**

It is. The build of the Anthropic SDK for TypeScript drops any statement whose doc comment contains `@internal` from the published types, and that includes an `import` sitting under a file-header comment.

For that reason the repository's CLAUDE.md lists tagging `@internal` loosely as a common mistake and says to tag only a declaration that no published type refers to. There is a check for it: `./scripts/lint` type-checks the built declarations, and also type-checks the generated tests against them. A tag that breaks either one fails in that script.